**Q:** Our form button just says "Submit". That's neutral and clear, so I'd guess Anthropic's marketing plugin would be fine with it?

**A:** It would prefer something more specific. The `content-creation` skill in the marketing plugin of Anthropic's knowledge-work-plugins repository uses that exact word as its weaker example: "Start your free trial" is better than "Submit". The principle is that a call to action (CTA), the prompt telling readers what to do, should be specific about what happens next. The skill also says to use action verbs, and it lists "Get", "Start", "Download", "Join", "Try" and "See".